**Q: I've just started on a Windows app that joins Zoom meetings with its own interface. Is there more than one way to get the video on screen?**

There are three, and the Zoom plugin's Meeting SDK (Windows) skill has a decision guide for choosing among them. The plugin is in Anthropic's knowledge-work-plugins repository under `partner-built/zoom-plugin`.

In the SDK-Rendered approach, built on `ICustomizedVideoContainer`, the Zoom SDK draws the video into your window and you control the layout. In the Self-Rendered approach, built on `IZoomSDKRenderer` plus raw data, you receive raw YUV420 frames per participant and draw them with your own engine. The Hybrid approach uses both together in one application. All three need Custom UI mode, which is turned on with `ENABLE_CUSTOMIZED_UI_FLAG`.